No allergy-season pollen briefing appeared this morning in a gardening app, and the developer can't tell whether the recurring agent job started at all.

The answer sits in the `deployment_run` record. In Claude Managed Agents (beta), a scheduled deployment runs an agent on a cron schedule, and each trigger attempt, scheduled or manual, writes one record with a `drun_` ID. The record shows the outcome in one of two ways. It carries the `session_id` of the session that was created, or it carries an `error.type`, for example `session_rate_limited_error`, `vault_not_found_error`, `environment_archived_error` or `agent_archived_error`. Those four are examples, so handling code should expect other values too.

The developer finds this morning's record with `GET /v1/deployment_runs?deployment_id=...`, sending the `anthropic-beta: managed-agents-2026-04-01` header. A `session_id` points to the session to inspect next, and an `error.type` names what went wrong with the attempt.